**The Claude-based platform used by over a third of the top 50 asset managers**

Over a third of the top 50 asset managers, along with Tier 1 investment banks and law firms, are served by one AI platform for knowledge work, by Anthropic's account. Anthropic's guide to Claude for the financial industry lists a case study crediting the platform with helping knowledge workers save thousands of hours. That platform, built on Claude, is Hebbia.